**`/mcp reconnect all` in Claude Code**

`/mcp reconnect all` was added to Claude Code's interactive terminal in version 2.1.284 (September 28, 2026). The command retries, in a single step, every MCP (Model Context Protocol) server that either failed to connect or needs authentication. It is typed in the interactive terminal session:

```
/mcp reconnect all
```